**Q: I join `files/` with `original_path` to pull each file out of an Artifact ZIP, and occasionally nothing is at that path. What am I missing?**

Use `exported_as` instead. In the `files.json` index of a ZIP archive of an Artifact version's files from the Compliance API's Download Code Artifact Content endpoint, each `files` entry has five fields:

- `original_path` is the file's path in the version.
- `exported_as` is its path in the archive.
- `sha256` is in lowercase hex.
- `size_bytes` is the size before compression.
- `mime_type` is the file's MIME type.

`exported_as` is built from the top-level folder, then `files/`, then `original_path`. However, a name that could not be saved or opened safely on every operating system is changed, so a path you assemble from `original_path` may not exist in the archive.